**The Meta Ads Skills - Automations.app plugin shows "Verified" in the Claude marketplace. That means Anthropic confirmed who the developer is, right?**

Yes, that is the meaning the marketplace gives. Verified is a developer tier, and the listing explains it in these words: "Verified plugins come from developers whose identity Anthropic has verified." For this plugin the developer is Automations.app, so the label tells you that Anthropic has verified the identity of Automations.app. The definition is stated in terms of the developer's identity. The Meta Ads Skills - Automations.app plugin, which contains twelve AI agent skills for Meta advertising, is filed under two marketplace categories, Marketing and APIs.